Claude Tag Bundles hold things such as instructions, repositories, plugins, credentials, and domains, and their contents stay editable in claude.ai under Claude Tag read-only mode. An organization owner or a Claude Tag admin can create a Bundle or change what it holds, and some other people can make limited changes. A channel's own Bundle can also be changed by people who can edit the channel. Any of these edits can affect what Claude can use in a channel. The Claude Tag API is in beta, for Claude Enterprise organizations only.